The founder of a small design studio wants to write to twenty marketing directors, with a first email and two follow-ups, each tailored to the recipient. She has the ideas but not the hours, and she wants to read every message herself before anything reaches a prospect.

The Apollo.io connector for Claude fits this arrangement. Its Claude marketplace listing says it can draft personalized, multi-step email sequences and create them in Apollo for the user's review. A sequence is a series of emails sent in steps, such as an introduction followed by reminders. She describes her studio and the directors she hopes to reach, Claude drafts the personalized steps, and the sequence is created in Apollo, the B2B sales engagement platform, where she can review the wording of each email.